Structured frameworks that define how sales reps qualify and advance deals, such as Sandler and MEDDIC, are specific to each customer, so an AI practice tool can integrate with them. Such integrations sit alongside conversation memory, evaluation rubrics and persona design in the work that engineers at Yoodli added on top of Claude. According to Yoodli CTO Derek Sessions, the core conversational intelligence comes from Claude, and his team's engineering turns it into practice that is structured and realistic.